Someone who attested to a control on the claude.ai Security posture page remains identifiable after departing the organization, and even after account deletion. Their user ID and their email address at that time stay readable, along with the IP address and user agent of the request. The reader needs a key covering the organization with either the `read:org_audit` or the `read:compliance_activities` scope. These values are recorded on every person-caused attestation activity in the Compliance API Activity Feed.